A genealogy site has been calling the Claude API with hand-built HTTP requests to turn census notes into readable family histories. The developer is tired of maintaining that code and wants a library, but the repository is several years old and she is unsure whether its tooling qualifies.

The library for TypeScript or JavaScript projects is the Anthropic TypeScript SDK. One command adds it:

```bash
npm install @anthropic-ai/sdk
```

Before switching, she compares her toolchain with the supported versions. The compiler must be TypeScript >= 5.0. On Node.js, the SDK supports 20 LTS or later versions that are non-EOL, meaning they have not reached end of life. For services on other runtimes, the minimums are Deno v1.28.0 and Bun 1.0. A project still on an earlier TypeScript or Node.js release falls outside the supported range and should be upgraded.